Claude 3D Builds was announced by Anthropic on Dec 21, 2026, as a beta feature of Claude. The announcement took the form of a Claude changelog entry titled "Introducing Claude 3D Builds, now in beta." That entry carries a Beta label, names Claude as the product, and gives the account type as Individual. The feature it introduced has Claude design a 3D model from a user's description of an object.